**Q: The Claude Academy course "Claude with Amazon Bedrock" has me writing an MCP server and an MCP client. So every MCP project means building both sides, right?**

No. In a typical Model Context Protocol (MCP) project, a developer implements either an MCP client or an MCP server, not both. The server is the side that provides functionality such as tools, and the client is the side that lets an application communicate with a server and use that functionality.

The "Claude with Amazon Bedrock" course builds both in a single project for teaching purposes, so that you can see how the two pieces work together. Treat that setup as a demonstration. In your own work, you would normally write only the side that your project needs.